# Forum answer: where do I look for running calls when compaction fires?

**Question.** We run two services on the Claude Messages API with async tools and threshold compaction (beta header `compact-2026-01-12`). One sends ordinary requests and, at each `compaction` block, swaps its message list for the block plus the last three messages. The other uses message threads. What should each inspect before discarding history?

**Answer.** Both rely on one definition. An async call may have several `tool_result` blocks, and only the latest one before the `compaction` block matters. If it has `status: "running"`, the call is running at that block. An old `"running"` result that a later result with another status has followed doesn't count.

The trimming service asks two questions at every compaction, before it replaces anything:

1. Was any call running at the block?
2. Does one of the three messages being kept hold a `tool_result` whose call lies further back?

A yes to either means that the calls need the original messages. Hold on to the whole list, append the response and continue the request. Locate the block by searching the response content, and don't infer it from `stop_reason`.

The thread service checks each time a response includes the block. The moment for it is after you confirm that the block's `content` isn't `null` and before you send the create request that would start a new thread from the summary. Search your own copy of every message you sent on the thread. Include the request that reached the trigger, even though the API didn't store that request's messages. If a running call turns up, don't send the create request; send the full conversation without `thread`, with the `compact_20260112` edit, the earlier messages and the block after them.